**Header component in Claude for Manufacturing artifacts**

The header is the opening component of every HTML artifact in the Claude for Manufacturing style guide. It holds three things: the plant or site name, the page's job in one line, and the time the page was generated. Hero banners and illustrations are excluded. Areas and shifts are named in the plant's own vocabulary, which comes from the config profile captured by the plugin's `onboarding` skill.

```html
<header class="page-header">
  <div>
    <h1>Data Quality Report</h1>
    <p class="meta">Fairview Plant · Generated Sep 8, 2026 06:12</p>
  </div>
</header>
```